**Q: My Go chatbot sends only the newest user message on each call, and the replies ignore everything said before. What am I missing?**

The history has to go out with each request. In the Anthropic Go SDK, you keep a `[]anthropic.MessageParam` slice, extend it after every turn and send all of it again. `message.ToParam()` converts Claude's response into a message that fits in that slice.

```go
messages = append(messages, message.ToParam())
messages = append(messages, anthropic.NewUserMessage(
	anthropic.NewTextBlock("Can you shorten that to one sentence?"),
))

message, err = client.Messages.New(context.TODO(), anthropic.MessageNewParams{
	Model:     anthropic.ModelClaudeOpus5_6,
	Messages:  messages,
	MaxTokens: 1024,
})
if err != nil {
	panic(err)
}
```

Append the assistant's reply first and the new user message second, then call `client.Messages.New` with the whole slice.